**Briefing: memory and context poisoning in AI agents**

**Subject.** Memory and context poisoning is one of the threat categories covered in Anthropic's guide "Zero Trust for AI Agents." It concerns agents that persist context across sessions or draw on stored and shared data.

**Core risk.** Persistent memory can be corrupted, and the agent's future reasoning then becomes biased or unsafe, or actively aids data exfiltration. Malicious instructions implanted in assistant memory can compromise the current session and all future sessions. The agent keeps serving the attacker's goals long after the initial injection.

**Variant 1: RAG poisoning.** Malicious data enters a vector database through poisoned sources, direct uploads or over-trusted pipelines. When the agent answers queries, it retrieves the contaminated context and produces false answers or executes targeted payloads.

**Variant 2: shared context poisoning.** Multi-tenant environments that reuse or share contexts are the target of this variant. Attackers inject data through normal interactions, and that data influences later sessions. A new user session may inherit the poisoned context, which leads to misinformation, unsafe code execution or incorrect tool actions.

**Variant 3: long-term memory drift.** The guide describes drift as subtler. Summaries or feedback from peer agents gradually shift an agent's stored knowledge or goal weighting, and behavioral deviations build up over time. They are difficult to detect because no single change appears malicious.

**Where each variant operates.** RAG poisoning works through the vector database, shared context poisoning through contexts reused across sessions in multi-tenant environments, and drift through the gradual effect of summaries and peer-agent feedback.